**Troubleshooting: the deploy finishes before the release note draft appears**

*Applies to:* the Python tutorial client for async tools in Claude Managed Agents (beta, `managed-agents-2026-04-01`), with an agent on `claude-opus-5-6` and one custom tool named `deploy`. Async tools let a client message the agent while a tool call is still running.

**Symptom.** You expected to see the release note draft while the deploy was in progress, but the deploy was already done by the time the draft was written.

**Cause.** The client works in three moves. On the `agent.custom_tool_use` event it launches the tool in the background, it then sends a `user.message` asking for the note, and it delivers a `user.custom_tool_result` once the tool returns. The placeholder that plays the part of your deployment code waits only 2 seconds, which can be less time than the agent needs to write the draft. Variation is also normal: the printed agent messages usually include both the draft and the deploy outcome, but their order and wording change between runs.

**Fix.** Lengthen the placeholder's sleep from 2 to 60 seconds:

```python
def run_deploy(tool_input: dict[str, object]) -> str:
    time.sleep(60)
    if "branch" not in tool_input:
        raise ValueError("branch is required")
    return "Deployed to staging."
```

Next, create a new session with async tools turned on, put its ID (it begins with `sesn_`) in the program's `session_id` variable, and rerun. The longer wait gives the draft time to arrive ahead of the result.

**Check.** The run should still close with `Session idle: end_turn`, which the program prints for a `session.status_idle` event whose stop reason is `end_turn`, showing that the turn has finished.